The Safety Cases API (beta) is one of two routes by which a response to a Safety Case can reach Anthropic; the other is a file. The routes are treated alike, and Anthropic counts whichever response arrives first. Since a response closes the Safety Case, a different answer sent afterward through the API doesn't replace the one already counted.